A Claude Enterprise organization that wants zero data retention for its Claude Code use cannot rely on Legacy ZDR (Anthropic's legacy zero data retention arrangement), since that covers Claude Code used with a Commercial organization's API keys, not Claude Code on Claude Enterprise. Two things are needed instead: the account has to qualify, and Anthropic has to perform a separate enablement. What the organization then receives is the distinct ZDR offering for Claude Code on Claude Enterprise.